**Q: I've been asked to get Claude Code spending under control, but our developers sign in different ways. Some use our Team plan and others go through the Claude Console. How does metering work?**

When an organization mixes sign-in methods, each developer is metered according to the one they authenticated with. A developer signed in through the Console is metered there, and one signed in with the Team plan is metered under that plan.

The cost controls you have depend on how the organization accesses Claude Code, and there are three routes: a Claude for Teams or Enterprise plan, the Claude Console, or a cloud provider. On the Console and on cloud providers, usage is billed per token to your organization.